The `wrap-up` skill in anthropics/launch-your-agent refreshes live Claude Managed Agents state whenever `my-agent/.env` holds a key. Claude is told to `source` that file and query the API for each session's `status` and `outcome_evaluations[]`, the deployment's `status` and `schedule.upcoming_runs_at`, and the latest `usage`. The API shapes are documented in `../launch-your-agent/references/cma-api.md`. For parsing, the skill's instruction is to use python with `strict=False`, and never jq.